**Q: I listed a couple of `skills` subdirectories in my Claude Code marketplace entry, and the rest of `skills/` stopped loading. The entry's `source` is the marketplace root. Doesn't a `skills` key add to the default folder?**

That depends on where the key is written. When a marketplace entry whose `source` is the marketplace root lists specific `skills` subdirectories, only those subdirectories load, and Claude Code doesn't scan the plugin's default `skills/` directory. That is the behavior you're seeing.

The additive behavior belongs to the plugin's manifest, `.claude-plugin/plugin.json`. A `skills` key there adds to the default `skills/` directory:

```json
"skills": ["./extra-skills/"]
```

In your entry, list every skill subdirectory that you want loaded.